An orchestra's operations team learns that the next build of its rehearsal-planning Claude plugin adds an MCP server. Their audit report still shows the plugin as `contained`.

The report is describing the build members have now. In the Plugins API, a plugin's `reach` (how far it reaches on members' machines and beyond) and `content_scan` (its scan result) belong to the served version. When `latest_version_id` differs from `served_version_id`, list the versions with `GET /v1/organizations/plugins/{plugin_id}/versions` and apply the same flagging tests to the newer, unserved one.

If it meets a test, download it by putting its ID in place of `{served_version_id}`:

```
GET /v1/organizations/plugins/{plugin_id}/versions/{served_version_id}/content
```

These `GET` calls take an Enterprise Admin API key and accept `read:plugins`. Claude Enterprise organizations have this API; Claude Console organizations and those with HIPAA readiness enabled do not.